**Workspaces: one per trust level**

Workspaces set who can reach vaults in Claude Managed Agents (beta): whoever is able to start sessions in a workspace can reference the vaults there. Vaults for workloads with different trust levels therefore go in separate workspaces. Each workload should then be limited to its own workspace. The preferred means is a Workload Identity Federation rule enabled only in that workspace, which gives the application short-lived Claude API access tokens and leaves no long-lived key to leak. Otherwise, use an API key scoped to the workspace.